`AddVideoToOrder(userId, position)` is the method on the Zoom Meeting SDK's Windows-only `ISetVideoOrderHelper` that assigns a user to a gallery position. Positions are 0-based, so position 0 is the first slot in the gallery, and there is a maximum of 49 positions. In the example from the Zoom plugin's Windows Meeting SDK guide, the host takes the first slot and two presenters follow:

```cpp
orderHelper->AddVideoToOrder(hostUserId, 0);      // Host at position 0
orderHelper->AddVideoToOrder(presenter1Id, 1);    // Presenter at position 1
orderHelper->AddVideoToOrder(presenter2Id, 2);    // Another presenter at position 2
```